**Claude API calls from AKS worked until our identity admins enabled Continuous Access Evaluation. We changed nothing on our side. Related?**

It can be. Continuous Access Evaluation (CAE), like a tenant token-lifetime policy, can extend the `client_credentials` token your pod gets from Microsoft Entra. The Claude Console wizard's **Microsoft Entra** tile creates the federation issuer with `max_jwt_lifetime_seconds` at `7500`, and a longer-lived token fails the exchange with `401` `Authentication failed`.

Decode the token and subtract `iat` from `exp`. If the result exceeds 7,500 seconds, raise `max_jwt_lifetime_seconds` to match on the **Issuers** tab of the Workload identity page. Tenants that also run managed identity workloads use `86400`, which covers both paths. A higher limit keeps a leaked Entra token exchangeable for longer, so disable the federation rule if a token leaks.